**Q: I'm using the Canva connector in Cowork rather than making REST calls. Which tools does Anthropic's canva-creator skill point to?**

The skill's Canva API reference, in the small-business plugin, maps four Canva MCP tools (the tools used through Cowork's Canva connector) to common needs.

- `export-design` returns a permanent download URL that is safe to embed, so it supplies lasting previews.
- `get-design-thumbnail` returns a thumbnail URL for a page. It is more stable than the thumbnail in an autofill response, but it is not permanent.
- `get-design` is for metadata only and returns the title, owner, page count and thumbnail.
- `upload-asset-from-url` handles uploads from the owner's machine. It takes one URL per call and returns an `asset_id`.

Of these, only `export-design` is described as giving a permanent link.